An auction house already has a Compute Engine worker that writes lot descriptions through the Claude API, signing in with its Google identity. Now a second worker is launching on Google Kubernetes Engine (GKE), and the developer has budgeted days for new token-fetching code and a separate issuer registration.

Most of that time is unnecessary. In Workload Identity Federation (WIF), a Google-signed token is exchanged for a short-lived Claude API access token. After GKE Workload Identity binds the pod's Kubernetes service account to a Google service account, the GKE metadata server returns the same kind of token as Cloud Run and Compute Engine. The issuer is still `https://accounts.google.com`, the `email` claim is the same, and so is the fetch URL on `metadata.google.internal`.

The Anthropic side is configured the same way too. The one Google issuer covers both workers, and workloads are told apart with federation rules, not issuers.